# Questions and answers: who approves an `ant apply`?

`ant apply`, in Anthropic's `ant` CLI (2.18.0 or later), turns resource files into live Claude Managed Agents resources. It prints a plan before changing anything, and the form of approval depends on where it runs.

**What happens in a shell with no terminal?**
The command prints its plan and exits without applying. A coding agent's shell is the typical case. Only `--yes` makes it proceed, whereas a terminal offers a (y)es / (n)o / (d)etails prompt.

**May a coding agent add `--yes` itself?**
The flag is the user's approval. The agent shows the dry-run plan and adds `--yes` once the user says to go ahead.

```sh
ant apply --dry-run -v agents/summarizer.md
ant apply --yes agents/summarizer.md   # after the user agrees
```

**Why might the plan list resources that were not passed?**
It also covers everything tracked in `claude-lock.json`, the file of resource IDs. An agent that sees changes to something it did not write should stop and ask.

**Who approves in CI?**
The merge does. From the directory holding `claude-lock.json`, normally the repo root, pull requests run `ant apply --dry-run agents environments`. Only a push to the default branch runs `ant apply --yes agents environments`, followed by a commit of the lock file. The resource directories are named explicitly instead of `.`.

**When is `--force` required?**
From `ant` 2.18.0, a deployment paused or unpaused since its last apply is refused, including one the server paused after a failed run. Applying it takes `--force`. Every time, the user checks that nobody changed the resources in other ways before the flag is added.

**What does `ant apply` leave out?**
Credentials, uploaded files and sessions are not managed by `ant apply`.